**Q: My understanding is that approval-gate hooks in Claude Code are a deployment feature. We don't let Claude deploy, so they're irrelevant to us, right?**

No, they still apply. A Claude Code hook is a script that runs before Claude acts and can allow, ask, or block, and hooks run wherever Claude acts. A release gate is the clearest example of an approval gate, which is why it gets the most attention, but nothing ties hooks to deployment.

Two uses come earlier in the lifecycle. During build, a hook can block edits to migrations and infrastructure when there is no change ticket. During testing, a hook can stop the agent from editing test files while it works on a fix task.